# Questions and answers: Claude Code settings for monorepos

**Must a team adopt all of the large-codebase settings together?**
No. Per-directory CLAUDE.md instruction files, `claudeMdExcludes`, `Read` deny rules, code intelligence plugins, `worktree.sparsePaths`, `--add-dir` or `additionalDirectories`, per-directory skills and plugins each work independently in Claude Code. Turning one on doesn't displace another, because they layer. Use those that match your repository.

**Another team owns a package I never touch. How do I keep its instructions out?**
Add its file to `claudeMdExcludes`. That setting exists to leave out the CLAUDE.md files of packages you never work in.

**Is that also how I keep Claude out of generated code?**
That job belongs to a different setting. To stop Claude from opening generated code, build output or vendored dependencies, write `Read` deny rules in `permissions.deny`.

**The repository is huge. Does a worktree have to contain all of it?**
It does not. With `worktree.sparsePaths` set, a worktree that Claude creates checks out just the directories the task requires.

**We have a CLAUDE.md in dozens of directories. Can we consolidate?**
A plugin distributed through an internal marketplace can stand in for many per-directory CLAUDE.md files. The conventions then live in one set that every developer installs.

**Can several of these run at once?**
Yes. A developer might exclude another team's CLAUDE.md, work under deny rules that cover build output, install the team's conventions plugin and use sparse worktrees, all in the same repository.